**DocuSign integration in vendor-agreement-review**

The `vendor-agreement-review` skill in Anthropic's claude-for-legal repository covers the case where the DocuSign MCP is connected and the agreement is ready to sign, meaning all greens or all issues accepted. Claude then offers to generate the envelope and to route it to signers in the right order according to the team's escalation matrix. The skill bars sending anything for signature without explicit instruction, stating: "'Ready to sign' is the lawyer's call, not yours."